Whether a company will dictate methods, process and sequence or will specify only the end result is one of four things Claude is told to find out about control over a proposed worker. The remaining three are who sets hours and schedule, where the person will work, and whether the person will supervise any company employees. These questions form the control portion of the intake in the worker-classification skill, which belongs to the employment-legal plugin in Anthropic's claude-for-legal repository and is intended for engagements that have not yet begun.